Subscription state does not survive a reconnection on a Model Context Protocol (MCP) stdio server under specification version 2026-07-28. Once a stdio connection has been terminated and set up again, the server keeps no record of the notification streams that the client had opened earlier. Restoring them is the client's job, and it MUST do so by sending `subscriptions/listen` again.